A warehouse systems engineer gave Claude a script that looks up stock by product code. Someone typed a code full of stray symbols, the script passed it along unchecked, and afterwards nobody could work out when the lookup had run.

The script is part of a custom skill, a package of instructions and code that teaches Claude an organization's workflow. Among its security considerations for custom skills, the Claude Cookbook lists two that match this incident. Under validation, scripts should sanitize their inputs. Under audit trail, skill usage should be logged for compliance.

An ordinary Python function can do both:

```python
import logging

def clean_code(raw: str) -> str:
    code = raw.strip()
    if not code.isalnum():
        raise ValueError("Invalid product code")
    logging.info("stock lookup skill used for %s", code)
    return code
```

Malformed codes are rejected, and each accepted lookup produces a log entry.